**Q: How does Claude actually end up in a call with Claude Meetings? I'd like it at all my meetings, but I'm wondering if there's anything I should do first.**

There are two routes in Claude Meetings: Claude joins a call when someone adds it, or when someone has auto-join turned on. Before you use either, Anthropic advises a check with the people you meet with. Its wording is: "Before you add Claude or turn on auto-join, make sure everyone on your calls is OK with being transcribed." The advice applies because Claude saves a transcript of the calls it joins, along with a summary and screen descriptions.